Most mornings, Priya hands Claude several chores at once and then wants an overview of all of them. Out of habit she types `claude`, lands in a blank conversation, exits, and types the longer command instead.

Claude Code has a setting for this. Agent view, the research preview screen that lists all your background sessions, can be what `claude` opens when it gets no arguments. Inside a regular `claude` session, Priya runs `/config` and turns on **Open agents view by default**. She can also skip the menu and set the key directly:

```text
/config defaultToAgentsView=true
```

She then exits that session and starts Claude Code again:

```bash
claude
```

Agent view appears in place of a new conversation.